**Q: For requests with US-only inference, do I multiply the SDK's reported cost by 1.1 myself?**

Not on Claude Agent SDK for TypeScript 0.3.239 or later. That release made `total_cost_usd` and `modelUsage.costUSD` include the 1.1× multiplier for US-only inference, also called data residency. The multiplier is included when the response reports `inference_geo: "us"`, so that value is the condition to look for when a cost figure seems higher than you expected. If you wrote your own 1.1× adjustment for an older SDK version, remove it when upgrading, because keeping it would apply the multiplier twice.